`assistant` messages in a Claude Messages API request don't have to come from an earlier response, since developers can write them by hand. In this Python SDK call, "Hello!" is written by the developer:

```python
import anthropic

message = anthropic.Anthropic().messages.create(
    model="claude-opus-5-6",
    max_tokens=1024,
    messages=[
        {"role": "user", "content": "Hello, Claude"},
        {"role": "assistant", "content": "Hello!"},
        {"role": "user", "content": "Can you describe LLMs to me?"},
    ],
)
print(message)
```

A `user` message follows it, so it isn't a prefill. Only an `assistant` message in the last position of `messages` is a prefill, and Claude Opus 5.6 answers that with a 400 error.